**I've been handed our Enterprise Frontier Safeguards application and I'm just an engineer. What identity, legal and financial information should I chase down?**

Start asking early, because other teams hold most of the answers for the Enterprise Frontier Safeguards (EFS, in beta) application in Anthropic's Verification Portal.

- **From you:** a government ID and a selfie, unless your identity is already verified in the portal.
- **From Legal:** the company's legal name and addresses; its registration country, number, and date; and the majority owner, along with any record of ownership.
- **From Finance:** at least one publicly available figure, plus where it comes from. Revenue, valuation, funding raised, or number of employees all qualify.

Public bodies and universities can skip some of these items. Cloud admins, Product and Security supply further details.